**`spend_limit_increase_request_id` path parameter**

`spend_limit_increase_request_id` is the only path parameter of the Claude API's Get Spend Limit Increase Request endpoint. Its type is string, and its value is the ID of the spend limit increase request that the caller wants to retrieve. It fills the placeholder at the end of the URL path:

```
GET /v1/organizations/spend_limit_increase_requests/{spend_limit_increase_request_id}
```

No other part of this path varies from call to call.